**Seeing a session's uncommitted changes in Claude Code**

To look over what a Claude Code session has changed but not yet committed, a person can open a pane next to the transcript. It lists the changed files one to a row and places all of their hunks below the list. The same command opens and closes it, recording `Diff panel shown` on opening and `Diff panel hidden` on closing. That command is `/diff`, supplied by the built-in `diff` mod, whose code sits in `mods/diff` of the anthropics/claude-code repository.